Someone who wants an app that calls Claude, works with files, and presents a rich React interface can build it in the Claude app, and can also view any artifact, fork it, and customize it. Anthropic listed these options, including the use of a Claude API inside an artifact, under "What you can do" when it described Claude-powered artifacts on July 25, 2025.